`sandbox.filesystem.ask` lists paths that you want to approve before Claude Code's sandboxed commands use them. It requires Claude Code v2.1.354 or later, can go in any settings file (user, project, local or managed), and is unset by default. The approval request comes after the block: if a blocked command's error names the path, you see a permission prompt once Claude finishes responding.